**Q: To move from an older Claude model to Claude Sonnet 5.6, do I have to set a thinking type at all, or can I just delete the field? It says "enabled" today.**

Deleting it works. What doesn't work is leaving this in place:

```text
thinking: {"type": "enabled"}
```

Models with preserved thinking reject that with a 400 error. They are Claude Fable 5.2, Mythos 5.2, Fable 5.1, Mythos 5.1, Opus 5.6, Opus 5.5, Sonnet 5.6, Sonnet 5.5, and Haiku 5.5. When a conversation moves to one of them, either send the adaptive type:

```text
thinking: {"type": "adaptive"}
```

or leave `thinking` out of the request, which also gives adaptive thinking on these models.